**I've improved a skill I made earlier. Do I have to create a brand new skill with a new ID every time, or is there some notion of revisions?**

Skills in the Claude Skills API are versioned, so you can add a version under the `skill_id` you already have. Two endpoints share the nested path:

```
POST /v1/skills/{skill_id}/versions   CreateVersion
GET  /v1/skills/{skill_id}/versions   ListVersions
```

CreateVersion creates a skill version, and ListVersions shows the versions of that skill. If the skill is used by a Claude Managed Agents agent, the entry in the agent's `skills` array can name a version alongside the ID:

```json
{ "type": "custom", "skill_id": "skill_abc123", "version": "1" }
```

The Skills API itself is out of beta and needs no beta header.